Adding a new file and seeing which files exist are the two Files API operations on Claude Platform that need no file ID in the URL. To add one, the TypeScript SDK offers `client.beta.files.upload({ file })`, which sends a `POST`. To see what exists, `client.beta.files.list(...)` sends a `GET`, and a `scope_id` query parameter can be attached to restrict the result to a single Claude Managed Agents session's output. With no `scope_id`, the result covers all files uploaded to the account. Both requests go to the same path, `/v1/files`.